The `ncr-writeup` skill, which writes nonconformance reports (NCRs) in Anthropic's Claude for Manufacturing plugin, normally takes on-hand quantities of suspect parts from the `inventory` tab of the consolidated workbook. If that tab is absent, the skill tells Claude not to treat the gap as zero on hand. Claude is to ask location by location, or read the ERP or an inventory export, and to record each answer as unverified until it has been confirmed.